# Timeline: when each function joins an international hire

The international-expansion skill belongs to the employment-legal plugin in Anthropic's claude-for-legal repository. Its Step 3 brings in four functions and ties three of them to milestones in the hiring process. EOR below means employer of record, a provider that employs staff locally and is the alternative to setting up a legal entity.

**At the start of the engagement: outside counsel.** The skill labels this function "required — do not skip." Local counsel researches the employment framework for the role and headcount and advises on it. Counsel also reviews or drafts the local employment agreement and flags structural issues with the proposed arrangement. The briefing request drafted in Step 4 is the agenda, and it goes out whole at the beginning instead of as piecemeal questions.

**Before an offer is made: HR / Total Rewards.** This team benchmarks benefits, compares compensation with the local market, and confirms which benefits are mandatory and which are supplemental.

**Before the first hire: tax counsel.** Tax counsel is always required at this point. The work has three parts: analyzing the risk of a permanent establishment (PE, a taxable presence in the country), determining whether an entity is required for tax purposes, and advising on how the jurisdiction taxes equity.

**Before the first paycheck: Finance / Payroll.** Finance identifies a local payroll provider or, when an EOR is used, confirms that the EOR handles payroll, local social contributions included. It budgets the mandatory employer contributions and, if the company uses an entity, sets up local banking.